A software company has been accused of using a patented technique, and its lawyer wonders whether the patent should have been granted at all. He wants the possible attacks on it laid out.

The infringement-triage skill in the ip-legal plugin of Anthropic's claude-for-legal repository includes a list of invalidity defenses to consider in its utility patent workflow. They are anticipation (§ 102), obviousness (§ 103), § 112 written description, enablement and definiteness, and § 101 subject-matter eligibility (*Alice* / *Mayo*). Alongside these, Claude notes known IPR or PGR outcomes, known prior art and known prosecution history.

The instruction attached to the list is "Flag each; do not opine." The lawyer therefore receives each defense marked for consideration, with no view from Claude on whether the patent is invalid. The patent mode output routes the matter to patent counsel.